On PowerShell, typing the completion command for Anthropic's `ant` CLI without quotes goes wrong before `ant` sees it: the word beginning with `@` is treated as a variable and vanishes from the arguments. Quoting the word avoids that:

```sh
ant '@completion' pwsh
```

Swapping `pwsh` for `bash`, `zsh` or `fish` covers the other three supported shells of this Claude API command-line client. The quoted argument to remember is `'@completion'`.